**Why did ABC Legal move to Claude Managed Agents if employees were already building their own automations?**

The problem was where those early agents lived. At ABC Legal, a U.S. legal document delivery company, they ran as scheduled tasks on individual employees' desktops, wherever the builder happened to put them. CTO Brandon Fuller wanted them off personal machines so they could run unattended, and he wanted a single view of what had been built, what it cost and whether it had run the night before. Deploying Claude Managed Agents gave the company one common deployment structure, shared workspaces, a single surface for audit and billing, and always-on agents running in the cloud instead of on someone's laptop.